Before an industry can be sized or its growth studied, it has to be defined. In the equity-research plugin from Anthropic's financial-services repository on GitHub, that definition records the NAICS/SIC classification, sets out scope and boundaries, and names related or adjacent industries. Three further parts follow, namely sizing the market, researching growth drivers and understanding industry structure. Together the four make up Industry Analysis, which is Step 5 of Task 1 (Company Research) in the initiating-coverage skill.